Preferring protocol version `2026-07-28` while keeping `2025-11-25` as a fallback takes one call in a Rust Model Context Protocol (MCP) client that uses the rmcp crate. The client tries `server/discover` for the newer version, and the older `initialize` handshake serves as the backup path. The Python and TypeScript tutorial clients negotiate the same way. In Rust, the call is `serve_with_lifecycle` with the mode `ClientLifecycleMode::Auto`, whose two fields hold the versions:

```rust
ClientLifecycleMode::Auto {
    preferred_versions: vec![ProtocolVersion::V_2026_07_28],
    legacy_version: Some(ProtocolVersion::V_2025_11_25),
}
```